A Claude Console organization might not support managing admins through the Admin API, in which case the Claude Console is the alternative to try. Before concluding that, confirm that the credential is one permitted to invite, promote, change or remove admins, and that the sending address qualifies; for an `ant` CLI sign-in token under IP allowlisting, that means an address on the list. The symptom prompting these checks is a 400 response on an admin-related request with no code in `error.details.error_code`.